A farming cooperative's developer removes two unneeded tools from an irrigation-advice agent after risk detection in Claude Managed Agents flags it. He considers the job done. The cooperative also has a mobile client that pins a specific version of the agent, plus a dozen sessions opened last week.

The edit alone leaves gaps. A session holds on to the tools it had when it began, so last week's sessions still carry both removed tools. He interrupts any that are running, then updates the tools of each session or archives it. Archiving can't be undone, and an archived session can lose its files.

The pinned version needs attention too. Any coordinators and clients that pin the agent's old version have to be updated, which here includes the mobile client.